Lifecycle status and retirement commitments for every Claude model are collected under the title Model deprecations, at https://platform.claude.com/docs/en/about-claude/model-deprecations in the Claude Platform docs. A developer opens it to confirm that a given model is still supported and to see what retirement commitment covers it. Claude Opus 4.8 falls within its scope. That model, released May 28, 2026, has the status Active (legacy), and its retirement is set for no sooner than May 28, 2027.